**Design note: response unions in the Anthropic Go SDK**

A union is a value that can take one of several shapes, called variants. For Claude API responses, the Anthropic Go SDK models a union as a single flattened struct that holds every field that any object variant can have. An illustrative union of `Dog` and `Cat` shows the idea:

```go
type AnimalUnion struct {
	// From variants [Dog], [Cat]
	Owner Person `json:"owner"`
	// From variant [Dog]
	DogBreed string `json:"dog_breed"`
	// From variant [Cat]
	CatBreed string `json:"cat_breed"`
	// ...

	JSON struct {
		Owner respjson.Field
		// ...
	} `json:"-"`
}
```

The layout follows the rule for all response structs in this SDK: fields are ordinary values rather than pointers or wrappers, and a `JSON` field stores metadata about each property. A shared field such as `Owner` can be read straight from the union without converting it first.

Variant-specific code converts the union. A method of the form `.AsFooVariant()` produces one named variant. Where the union has `.AsAny()`, that method fits a type switch, shown here on an `AnimalUnion` value named `animal`:

```go
switch variant := animal.AsAny().(type) {
case Dog:
case Cat:
default:
	panic("unexpected type")
}
```

Some unions can also hold a primitive value. The SDK places the fields for those primitives next to the object properties in the same struct. Their names begin with `Of`, and they are tagged `json:"...,inline"`.

Properties that a response struct does not define are available elsewhere. The `.JSON` struct's `ExtraFields` map, of type `map[string]respjson.Field`, holds them, which helps when the API has a feature that the SDK does not yet have.